cURL can call Claude on an Amazon Bedrock global endpoint (the dynamically routed type) by sending a request to a `bedrock-runtime` URL whose path contains the model ID. The `--aws-sigv4` and `-u` options supply signing details and AWS keys, and the session token travels in a header. The JSON body holds `anthropic_version`, `max_tokens` and `messages`.

```bash
curl https://bedrock-runtime.us-west-2.amazonaws.com/model/global.anthropic.claude-opus-5-6/invoke \
  --aws-sigv4 "aws:amz:us-west-2:bedrock" \
  -u "$AWS_ACCESS_KEY_ID:$AWS_SECRET_ACCESS_KEY" \
  -H "x-amz-security-token: $AWS_SESSION_TOKEN" \
  -H "content-type: application/json" \
  -d '{
    "anthropic_version": "bedrock-2023-05-31",
    "max_tokens": 1024,
    "messages": [{"role": "user", "content": "Hello, world"}]
  }'
```